**The manifest's `types` field**

`types` is a field in a Claude Code plugin manifest, `.claude-plugin/plugin.json`. For a mod that uses `$.state` (session-long reactive storage), it holds the path of the type declaration file where the state values are declared. With the field present, `claude plugin validate` can check the mod's code against that file. The manifest of the `hello-tabs` mod looks like this:

```json
{
  "name": "hello-tabs",
  "version": "0.1.0",
  "description": "Opens a pane with two tabs and a counter",
  "author": { "name": "Your Name" },
  "types": "./types/index.d.ts"
}
```